**Allowed AWS hosts in Claude Tag**

**Allowed AWS hosts** is a field on an AWS role connection in Claude Tag's federated agent access, which lets Claude work in Slack channels under the organization's agent identity. It accepts only hosts that end in `.amazonaws.com`. An entry can be one specific host, such as `s3.us-east-1.amazonaws.com`, or a wildcard, such as `*.amazonaws.com`. A host with any other ending isn't accepted.